**Q: Which IDs go into the EFS Terraform file on Google Cloud? I have a bucket project, an Anthropic org, and no idea what goes where.**

For Enterprise Frontier Safeguards (EFS, in beta) on Claude models on Google Cloud (Google managed), `project_id` takes the bucket project, and `anthropic_org_id` takes the ID shown in the Claude Console's organization settings. Save `main.tf` beside the unpacked `module` folder:

```hcl
module "anthropic_cms" {
  source           = "./module/cms-setup"
  project_id       = "BUCKET_PROJECT_ID"
  anthropic_org_id = "YOUR_ANTHROPIC_ORGANIZATION_ID"
  contents         = "records_transcripts_cases"

  buckets = {
    us = {
      name           = "YOUR_BUCKET_US"
      location       = "us-west3"
      endpoint_group = "us"
    }
  }
}

output "anthropic_enrollment" { value = module.anthropic_cms.enrollment }
```

Include a bucket for each region you use, then apply it with Terraform 1.9 or later:

```bash
gcloud auth application-default login
terraform init
terraform plan -out=efs.plan
terraform apply efs.plan
```